Acting on one record at a time in Greenhouse is handled by individually named tools that Claude can call. Candidate-related examples are `add_candidate_note`, `anonymize_candidate`, `convert_prospect_to_candidate` and `create_applied_candidate_tag`. Others include `activate_user`, `create_application`, `create_approval_flow`, `create_attachment` and `create_blocked_spam_source`. All nine appear in the tool list that the Claude marketplace shows for the official Greenhouse MCP server, which connects Claude to a Greenhouse recruiting workspace.